# Peer review: a history module checked against "AI Fluency for educators"

Marcus drafted a module on the Industrial Revolution with an AI chat tool. A colleague reviewed it using what the Claude Academy course "AI Fluency for educators" teaches. That course explains how Delegation, Description, Discernment, and Diligence, the 4Ds of the AI Fluency Framework, apply to teaching practice.

**Comment 1, planning.** "Your objective says students will 'appreciate the era', which nobody can measure. The course has you apply the 4Ds to articulate measurable learning objectives. It uses them for two other planning tasks as well, identifying essential course content and mapping the learning journey. I count twelve topics here with no stated order, so both tasks still need doing."

**Comment 2, materials.** "The slides assume graduate-level reading and the quiz assumes first-year students. The course teaches creating lecture slides, study guides, in-class exercises, and assessments through AI collaboration that is grounded in the teaching context you have established. Please redo these two from the same description of your class."

**Comment 3, accuracy.** "Two dates on slide four disagree with the assigned textbook. Verifying accuracy is part of Diligence as the course describes it."

**Comment 4, AI's role and integrity.** "Nothing records what the AI contributed. Diligence in AI-assisted course development also covers documenting AI's role and maintaining academic integrity. Add a note on which materials the AI helped draft, and check the quoted passages in the study guide against their originals."